An online furniture shop has a lead agent that refreshes catalog listings with help from a copywriter agent. Its instructions say only "update the catalog", and the developer is about to write client code that decides which jobs go to the helper.

No orchestration code is needed in a Claude Managed Agents multiagent session (beta). The coordinator, the agent that delegates, receives delegation tools automatically and decides when to use them. Its `system` prompt guides that decision and should cover four points: what to hand off and to whom, how many subagents to run at once, what to keep for itself, and what is too small to delegate.

```python
system="Hand product descriptions to Copywriter, three at a time. Keep pricing decisions and the final summary for yourself. Fix single typos directly; they are too small to delegate."
```

That string is the `system` argument of the coordinator's `client.beta.agents.create()` call in the Python SDK.